**Q: Claude Tag used to chime in on its own in our busiest Slack channel. Lately there's been nothing, and nobody changed a setting or saw an error. What happened?**

The likely cause is message volume. When a lot of messages pile up in a channel since Claude Tag last posted there, it stops reading that channel, and its unprompted replies stop too. Claude Tag doesn't announce this, so the absence of a notice is expected.

The fix is to mention Claude in the channel, which starts it reading again. Even then, Claude Tag answers top-level channel messages without a mention only sometimes, when it judges it can answer the question or pick up the task.